`admin` is one of the Cargo features (optional, named parts of a Rust crate) offered by the Anthropic Rust SDK, which is in beta. What it contributes is the Admin API. A Rust project that depends on the `anthropic` crate enables it like this:

```bash
cargo add anthropic --features admin
```

With the feature turned on, the SDK includes its Admin API support alongside the rest of the library.